Commit messages from a developer's Git hook must be one summary line, a blank line and a short paragraph, with no chatty introduction. The hook once secured this by writing the first characters of the reply for Claude. It now targets Claude Opus 5.6 (`claude-opus-5-6`), which returns a 400 error for such a prefill (an `assistant` message placed last in `messages`).

Because the layout isn't schema-following JSON, it belongs in the system prompt, which is the `system` field of a Messages API request. The developer describes the layout there, asks for a direct answer with no preamble, and ends `messages` with a `user` message containing the diff.

The guarantee is weaker than before. A prefill fixes how the response starts, and a system prompt instruction does not. The hook therefore inspects the response's text before committing anything.